**Does an older grading tool need a newer model first?**

A tutoring company still runs its essay-feedback service on Claude Sonnet 4.6. The team wants every reply to fit a fixed data layout and assumes that a model upgrade must come first.

It need not. Structured outputs, which hold Claude's responses or tool inputs to a JSON schema, work on the earlier Claude Sonnet 4.6, Claude Opus 4.7, Claude Opus 4.6 and Claude Opus 4.5. If the team upgrades later, the supported list also includes:

- Claude Fable 5, 5.1 and 5.2
- Claude Mythos 5, 5.1 and 5.2
- Claude Opus 5.6, 5.5, 5 and 4.8
- Claude Sonnet 5.6, 5.5 and 5
- Claude Haiku 5.5 and 4.5

One exception matters when picking a target: in a CMEK organization, structured outputs are not available for Claude Fable or Claude Mythos models.